**Troubleshooting: Claude Sonnet 5.5 rejects an extended thinking request**

Extended thinking is the Claude API feature in which Claude reasons before answering. Code written for the older form of this feature can fail on Claude Sonnet 5.5. Three causes are worth checking.

*Cause 1: a manual thinking budget.* The request sends `thinking={"type": "enabled", "budget_tokens": N}` and gets a 400 error of type `invalid_request_error` with this message:

```
"thinking.type.enabled" is not supported for this model. Use "thinking.type.adaptive" and "output_config.effort" to control thinking behavior.
```

Replace the legacy form with adaptive thinking, `thinking={"type": "adaptive"}`, in which the model chooses how much to think, and steer it with `output_config={"effort": ...}`.

*Cause 2: sampling parameters.* Claude Sonnet 5.5 refuses any value other than the default for `temperature`, `top_p` or `top_k`. The restriction holds whether or not thinking is in use, so changing the thinking setting will not clear it. Leave all three at their defaults.

*Cause 3: a pre-filled response.* Pre-filling means writing the opening of the assistant's reply yourself so that Claude continues from it. This cannot be done with extended thinking on Claude Sonnet 5.5. Remove the partial assistant reply from the request.

A request with all three problems fixed looks like this in the Python SDK:

```python
import anthropic

client = anthropic.Anthropic()
messages = [{"role": "user", "content": "Explain quantum computing."}]

response = client.messages.create(
    model="claude-sonnet-5-5",
    max_tokens=16000,
    thinking={"type": "adaptive", "display": "summarized"},
    output_config={"effort": "high"},
    messages=messages,
)
```

The `"display": "summarized"` setting returns a summary of the reasoning. On this model the default is `"omitted"`, which returns thinking blocks with empty text.